A support operations lead keeps finding that agents in a dozen Slack channels have asked Claude to answer only when mentioned, so tickets sit without a first reply. She wants those settings locked everywhere.

Claude Tag, which is Claude working in Slack channels on Team and Enterprise plans, has a setting for this called `Channel member edits`, on each scope's Advanced tab. Set it to `Block` on a workspace's page, or on the Slack page (the organization-wide root), and the whole `Configure` page turns read-only for members in every channel beneath. Claude Tag also declines to change `How Claude participates` when anyone asks in Slack.

One exception applies. A channel manager, who on Enterprise is someone an Owner or a Claude Tag admin has delegated a channel's setup to, can still edit that channel's instructions and default model and change `How Claude participates`, whatever this setting says.